**Changing Claude Code settings from VS Code or the desktop app**

People who use Claude Code through the VS Code chat panel or the desktop app adjust settings either in that app's own settings or by editing a JSON settings file by hand. The menu of personal options that terminal users have, covering items like theme, editor mode and verbose output, can't be opened from either of those surfaces. That menu is the `/config` command, which is a feature of the terminal interface.